About 90 methods are listed in the header `zoom_video_sdk_delegate_interface.h`, according to the video-sdk/linux skill of the Zoom plugin in anthropics/knowledge-work-plugins. A developer using the Zoom Video SDK for Linux cannot override just the interesting ones: the skill's warning is that every pure virtual method needs an implementation, with `{}` serving as the body of unused callbacks. The interface this rule applies to is `IZoomVideoSDKDelegate`.

```cpp
virtual void onShareSettingChanged(ZoomVideoSDKShareSetting) override {}
```